**Preloading skill content for a subagent in Claude Code**

A subagent in Claude Code can reach a skill in two ways. It can discover and invoke project, user, or plugin skills while it works, using the Skill tool, even when nobody listed them for it. Or it can have a skill's entire content in context from the moment it launches, with no on-demand step. The second behavior comes from naming the skill in the subagent's `skills` field.